**`passed`, `matches_profile`, `exceeds_baseline` and `failed_check_accepted_risk`**

These four `status` values in the Claude Compliance API security posture response belong to automatic controls, and all four have the `rating` `passed`.

| `status` | Meaning |
| --- | --- |
| `passed` | The current value meets the recommended value. |
| `matches_profile` | The current value equals the recommended value. |
| `exceeds_baseline` | The current value is stricter than the recommended value. |
| `failed_check_accepted_risk` | The automatic check fails, and an accepted risk is in effect. |

The Security posture page shows each of them as Passed.